Server-side compaction and context editing are two Claude Platform features for managing the context window, and they fit different situations. Compaction, in beta on Claude 4.6 and later models and Claude Mythos Preview, is the choice when conversations regularly approach the window's limit: it summarizes earlier turns on the server. Context editing adds strategies for more specialized needs, namely tool result clearing, which removes old tool results in agentic workflows, and thinking block clearing, which manages thinking blocks from earlier turns.